As a substitute for a flag, `allowed_hosts` works in one case and fails in another when a Claude Managed Agents environment uses `limited` (deny-by-default) networking. For MCP servers it works: listing the domain of every MCP server the agent declares takes the place of `allow_mcp_servers: true`. For package registries it fails: `packages` requires `allow_package_managers: true`, and a request without that flag returns a 400 even if the registry's host appears in the list.